A finance manager reviewing an engineering proposal asks why the team picked a Claude model with a higher price per token, the unit by which models are priced, when cheaper ones exist. Anthropic's model selection article of July 24, 2026 addressed this. It said cost-per-task is often lower for more intelligent models, especially at lower effort levels, even if the price-per-token is higher. The reason it gave is that more capable models often take fewer turns and less thinking time to get most tasks right. The figure for the manager to compare is therefore the cost of a finished task. The article raised a second point that concerns the engineers: starting with a smaller model can make it harder to distinguish model failures from setup failures when something goes wrong.